**"Input should be greater than or equal to 1024": which input?**

*Total beginner here. I turned on extended thinking in my Claude API call, typed 500 as the budget because it sounded like plenty, and got this back:*

```text
thinking.enabled.budget_tokens: Input should be greater than or equal to 1024
```

The input in question is `budget_tokens`, the number that sets how deeply Claude thinks under extended thinking. The API enforces a minimum of 1,024, so 500 triggers this 400 `invalid_request_error`. Raise the value to 1,024 or higher and this error goes away.

Look at `max_tokens` while you're editing. Unless interleaved thinking is in effect, it has to be greater than the budget, so a budget of 1,024 needs a `max_tokens` above 1,024.